**If our hooks endpoint times out, can we find out afterward that a request skipped inspection?**

Yes, when your Inference hooks configuration is set to fail open. The Compliance API feed (`GET /v1/compliance/activities`) records an `inference_hooks_request_failed_open` activity for a request that went ahead without inspection because no verdict could be obtained. Its `reason` field says why, with one of four values: `"endpoint_error"`, `"endpoint_timeout"`, `"internal_error"` or `"unspecified"`. One exception applies: while the Inference hooks circuit breaker is tripped, no per-request Inference hooks activities are recorded, so these entries won't appear for that period.

```
GET /v1/compliance/activities?activity_types[]=inference_hooks_request_failed_open
```